**Does revoking Anthropic's access empty the bucket?**

It doesn't. Some of what's in your Amazon S3 bucket sits there until you delete it, and some sits there until the bucket's lifecycle rules expire it. The data that waits for you, once Anthropic's access is removed, is Sealed Safety Data. The data that waits for the lifecycle rules is the Transcripts and Safety Cases written before you stopped using the bucket. Both behaviors apply to customer-owned storage in Enterprise Frontier Safeguards (beta) on Claude Platform.